**Checking media state and video capability in the Zoom Video SDK for Linux**

Frames per second for a video source are stored in a field called `frame`, not `fps`, which sits beside `width` and `height` in the Linux Zoom Video SDK's `VideoSourceCapability` struct. Mute state, audio connection and audio type are `isMuted`, `isAudioConnected` and `audioType` (a `ZoomVideoSDKAudioType`), grouped in `ZoomVideoSDKAudioStatus`. Whether video is on and has a source is reported by `isOn` and `hasSource` in `ZoomVideoSDKVideoStatus`.

```cpp
struct VideoSourceCapability {
    unsigned int width;
    unsigned int height;
    unsigned int frame;  // FPS
};
```